The "Required organization" device policy in Claude Desktop got stricter handling of invalid values in v1.49585.0 (2026-09-08). An invalid value began to block sign-in with a configuration error, and that error was shown in the diagnostic report. Before this release, the app ignored an invalid value for the policy.